A slide deck, dashboard, financial model, or research brief can be requested without naming the apps involved or setting a level of effort. You state the need, both of those choices are made for you, and the result arrives as an editable file to review. The place to look for completed work is the **Make** tab of Claude Duet, Anthropic's research preview of Claude for invited Pro, Max, and Ultra users, which works in the apps you have connected.